**Updating cases and agents from Claude**

A fraud investigator starts her shift with two items. One flagged account needs its record checked and brought up to date. She has also been asked to look at how one of the team's AI agents is set up and to change it. Her company uses Taktile, a decision platform for financial services.

Both items fall within what the Taktile connector for Claude offers. Its marketplace listing names two capabilities: "Look up and update cases in Case Management" and "Inspect and update your Taktile Agents."

Case Management is the part of Taktile that holds cases, so her flagged account's case can be looked up and updated there. Taktile Agents can form part of the logic of automated decisions, and the connector lets her inspect hers and update them. In both areas the connector supports changing things as well as reading them.